List chats in the Compliance API (Claude Enterprise only) takes query parameters for sorting, time bounds and page size. This cURL request, authenticated with a Compliance Access Key, asks for chats updated at or after the start of June 1, 2025 (UTC), with a `limit` of 100:

```bash
curl -G "https://api.anthropic.com/v1/compliance/apps/chats" \
  -H "x-api-key: $ANTHROPIC_COMPLIANCE_ACCESS_KEY" \
  -H "anthropic-version: 2026-10-21" \
  --data-urlencode "order_by=updated_at" \
  --data-urlencode "updated_at.gte=2025-06-01T00:00:00Z" \
  --data-urlencode "limit=100"
```

No `user_ids[]` value is sent, so the list is organization-wide. The `updated_at.gte` bound has to be paired with `order_by=updated_at`.